**How long inference waits for an Inference hooks verdict**

Inference hooks sends an organization's prompts and responses to an endpoint for inspection, and inference has a separate waiting time for the verdict on each. The Claude Compliance API reports both limits, in milliseconds, in the `inference_hooks_config_updated` activity that `GET /v1/compliance/activities` returns when the configuration is created or changed. The wait on the response's verdict is `final_verdict_timeout_ms`, and the wait on the prompt's verdict is `prompt_verdict_timeout_ms`.